**I'm building a viewer on top of our EFS bucket. Which keys should it list?**

On Claude Platform, a customer-owned bucket for Enterprise Frontier Safeguards (EFS, in beta) separates these files by prefix:

| Prefix | Contents | Writer |
| --- | --- | --- |
| `transcripts/` | Transcripts | Anthropic |
| `review-cases/`, `review-summaries/`, `review-notices/` | Safety Case files | Anthropic |
| `review-responses/` | Your team's responses | Your team |

Design the viewer for files that disappear. The setup file that you got from the Claude Console includes lifecycle rules, and those rules expire everything under these prefixes, your own responses included, after the number of days set for each.